The host list of a `limited` Claude Managed Agents (beta) environment is `allowed_hosts`, spelled `allowedHosts` in Java and PHP and `AllowedHosts` in C# and Go. It applies to the `web_search` and `web_fetch` tools as well as to sandbox code. An agent that uses only those two tools therefore has no need for `unrestricted` networking when its sites can be listed. One side effect needs attention: any host added for the tools becomes reachable from code in the sandbox too.